The treasurer of a community sports club sees one cash figure in the club's books and another on the month-end bank statement. She wrote several checks late in the month and suspects they explain part of the gap.

What she needs is a bank reconciliation. The reconciliation skill in Anthropic's finance plugin (anthropics/knowledge-work-plugins) describes it as comparing the general ledger (GL) cash balance to the bank statement balance. She obtains the statement balance as of period end and pulls the GL cash balance as of the same date. She then identifies outstanding checks, which were issued but have not cleared at the bank, and deposits in transit, which are recorded in the GL but not yet credited by the bank. Next come bank charges, interest or adjustments not yet recorded in the GL. The last step is reconciling both sides to an adjusted balance.